**Why does my Rust agent client handle tool calls one by one?**

*My Claude Managed Agents client in Rust seems to process tool calls strictly in sequence. Is the SDK limiting me?*

The cause is the shape of your loop. Managed Agents, reached through `client.beta()` in the Rust SDK, sends a session's events over a stream that you read like this:

```rust
while let Some(event) = stream.try_next().await? {
    // run the tool or ask for approval here
}
```

When the body runs a custom tool (one that your code executes) or waits for an approval inline, `try_next()` isn't called again until that work is done. Nothing is read from the session's stream in the meantime, so the loop answers a single call at a time. Moving slow work into `tokio::spawn` lets it keep reading.